When nothing changed before the last cache breakpoint, Claude API cache diagnostics returns the same value as when the request never opted in, or when a first turn passed `previous_message_id: null`. All three situations produce `null`, so interpreting it depends on knowing what the request sent. The other two outcomes are objects: `{"cache_miss_reason": null}` and `{"cache_miss_reason": {...}}` with a reason attached. These three shapes are the full set of values for the `diagnostics` field of the response `Message`.